Tomás has just finished an MCP server for his company's ticketing product and is writing the setup instructions for customers. His draft says "install our MCP server" throughout, and a colleague asks whether a support manager using Claude will recognize that phrase.

The word that customers will meet in Claude is "connector." The Model Context Protocol (MCP) is the open standard behind Claude's connectors: when a developer builds an MCP server and someone adds it to Claude, that person sees it as a connector. The two terms describe the same integration from different sides, with "MCP server" naming what the developer builds and "connector" naming what the user sees. Tomás can therefore tell customers to add the ticketing connector to Claude, and keep "MCP server" for his engineering notes.